**Which request fits the question? A guide to reading Zoho Books data through Claude**

The Zoho Books plugin for Claude offers four ways to look at accounting data. Picking among them depends on what the user wants to know.

| The need | What to ask Claude for | What it covers |
|---|---|---|
| A figure about transactions | An answer from the data | Invoices, customer payments, expenses, quotes, orders |
| A standard report | One of the key reports | Profit and Loss, Balance Sheet, Cash Flow, Aging |
| Who still owes money | Receivables | Unpaid invoices, overdue invoices, outstanding balances |
| Where to start today | A quick rundown | Overdue invoices, open quotes, pending orders |

**Choose a data question or a report when time periods matter.** Both can be requested for any period, and both support comparison across periods. Someone checking expenses in one quarter against the previous quarter would ask a data question, while someone wanting two Cash Flow reports side by side would ask for the report.

**Choose receivables tracking when the next step is chasing payment.** Besides showing what is unpaid or overdue, this feature can produce a drafted payment reminder for each customer.

**Choose the rundown when priorities are unclear.** It reaches beyond invoices to quotes still open and orders still pending, and it ranks the items by what matters most.

Overdue invoices appear in both of the last two options: alongside balances and reminders in one, and alongside quotes and orders in the other.